**Q: Before I ask Claude to analyze my campaigns, I assume I have to merge the social, search and email numbers into one sheet myself. That eats my whole afternoon. Any shortcut?**

You can skip the manual merge. Building a unified view of campaign data from several channels takes hours by hand, and Claude does that consolidation and the analysis together. It processes multiple data sources, looks for patterns by channel, identifies opportunities to reallocate budget, and delivers recommendations you can act on. Upload the data for each channel in your chat with Claude and ask for the combined analysis in one request.